**Why the timing of a link matters**

Allow a few minutes between your final settings change and the moment you link a customer in Claude Platform's Linked billing beta. A setting can already be saved on the app's page in the Claude Console while the server that handles authorization has not yet received it. The delay can run to a few minutes, and the server that the change has to reach is `auth.claude.com`.